Whether the cluster's network plugin enforces NetworkPolicy is worth checking before relying on the Claude Enterprise MCP tunnel Helm chart to restrict where the tunnel pods can connect. Without that enforcement, the chart's egress (outbound traffic) policy does nothing. On a Kubernetes cluster that has it, the operator switches the restriction on by giving `networkPolicy.egress.enabled` the value `true`.